"My skill switched itself off" is the whole ticket that lands with Grace at the IT help desk. The sales rep who filed it says the skill had appeared in Claude without any action from him, and now it is off, again without his touching it.

Grace can confirm this in the Claude Compliance API's activity feed. The `claude_skill_auto_disabled` activity, returned as a `ClaudeSkillAutoDisabled` object, is recorded when a skill that had been turned on for a member automatically is turned off for them automatically, not by the member.

```
GET /v1/compliance/activities?activity_types[]=claude_skill_auto_disabled
```

Three fields are required: `actor`, `reason`, which says why the skill was turned off, and `user_id`, the member it was turned off for. Grace finds the entry whose `user_id` matches the rep and reads `reason` before she answers the ticket.